**Will Claude Code nudge Claude to look in on background subagents that have been running a long time? I never see it happen.**

It won't unless you give it a schedule. `CLAUDE_CODE_WORKER_CHECKIN_SCHEDULE` sets how long Claude Code waits before each reminder to Claude to check on background subagents that are still running, and when it is unset there are no reminders. Two conditions apply: you need Claude Code v2.1.283 or later, and `CLAUDE_AUTO_BACKGROUND_TASKS` must be set to `1`.

The wait is given in whole seconds. This setup reminds Claude every ten minutes:

```bash
export CLAUDE_AUTO_BACKGROUND_TASKS=1
export CLAUDE_CODE_WORKER_CHECKIN_SCHEDULE=600
claude
```